**How do I see what my Claude Code session is costing, and how close I am to my plan limits? Someone told me `/cost`, someone else `/stats`.**

Both of them were right, because `/cost` and `/stats` are aliases of a single Claude Code command, `/usage`. It shows the session cost, your plan usage limits and your activity stats. Typing `/stats` opens that view on the Stats tab.

What else appears depends on your setup. On a Pro, Max, Ultra, Team or Enterprise plan, `/usage` adds a breakdown of what counts against your plan limits. If you work behind a Claude apps gateway that tracks spend, it shows what you have spent through that gateway.